Kofi maintains an agent that checks delivery slots on a supplier's site. One run hung because the model asked to pause far longer than his hosted browser allows, and in another his typing method broke on a missing field. He expected the TypeScript types to have filtered such input.

The Anthropic TypeScript SDK's beta browser toolset (`browser_toolset_20260801`) checks very little at run time. It verifies that `navigate`'s `url` is a string and that `file_upload`'s `paths` and `document_ids` are lists of strings. Everything else reaches the driver as the model sent it.

Validation is therefore Kofi's job. In each member he overrides, he throws `ToolError`, imported from `@anthropic-ai/sdk/helpers/beta/toolsets`, for a missing or malformed field. He also throws it when the `duration` of a `wait` or `hold_key` call is longer than his backend supports. The model reads the error text and the run continues.